**Looking up one skill by its ID in the Claude API**

An application that already holds a skill's identifier and wants the record for that skill sends a `GET` request with the ID at the end of the path:

```
GET /v1/skills/{skill_id}
```

What comes back is a `BetaSkill` object describing the skill that was named. The Claude API calls this operation Get Skill and lists it among its beta endpoints.